Three values describe where a customer stands in Anthropic's Enterprise Frontier Safeguards (EFS) decision: `pending`, `active` and `rejected`. A Python backend finds the current one by creating a client, loading the customer's user profile by its ID and looking at the profile's programs.

```python
client = anthropic.Anthropic()

profile = client.user_profiles.retrieve(profile_id)

print(profile.programs)
```

Within that output, the platform acts on `programs.efs.status`. Code written with the C# or Go SDK reads the same value as `Programs.Efs.Status`.